`claude-fable-5-1` (Claude Fable 5.1) differs from earlier models in one aspect of tool use: it may make fewer parallel tool calls, that is, fewer cases of several calls in one response. The difference shows most in long agent loops where the next reads are only implied, including custom coding agents, bash and text editor harnesses, and computer use. Standard function calling is unaffected. The remedy is an added instruction to batch independent tool calls.